New front-desk hires at a hotel chain ask an assistant about late checkout and loyalty perks. The developer already has a search function over the company's internal articles and needs Claude to be able to request a lookup.

In the Claude Messages API, the lookup is a custom tool defined by `name`, `description` and `input_schema`, a description of the arguments that Claude supplies. It is passed through `tools`. With the Python SDK:

```python
client = Anthropic()

knowledge_base_tool = {
    "name": "search_knowledge_base",
    "description": "Search the company knowledge base for information",
    "input_schema": {
        "type": "object",
        "properties": {"query": {"type": "string", "description": "The search query"}},
        "required": ["query"],
    },
}

response = client.messages.create(
    model="claude-opus-5",
    max_tokens=1024,
    tools=[knowledge_base_tool],
    messages=[{"role": "user", "content": "When is late checkout allowed?"}],
)
```

The application runs the search itself. It returns the hits as `search_result` content blocks in a tool result, with `"citations": {"enabled": true}`, so that Claude cites the articles.